**Following hooks as they run**

To observe a hook starting, making progress and responding, a consumer of the Claude Agent SDK for TypeScript can watch for the messages `hook_started`, `hook_progress` and `hook_response`. Getting these lifecycle messages across every hook event type is controlled by an option that release 0.2.89 introduced. The option to enable is `includeHookEvents`.